A sales-coaching product obtains a fresh Slack token for a user and has been adding another stored login each time. Claude Managed Agents supports rotating the existing one: a credential in a vault (the container for MCP server logins) is updated with `client.Beta.Vaults.Credentials.Update` in the Go SDK's beta namespace, for example after a token refresh.

```go
_, err = client.Beta.Vaults.Credentials.Update(ctx, credential.ID, anthropic.BetaVaultCredentialUpdateParams{
    VaultID: vault.ID,
    Auth: anthropic.BetaVaultCredentialUpdateParamsAuthUnion{
        OfMCPOAuth: &anthropic.BetaManagedAgentsMCPOAuthUpdateParams{
            AccessToken: anthropic.String("xoxp-new-..."),
        },
    },
})
```

The placement of IDs differs from creation. `Credentials.New` takes the vault ID as its positional argument, whereas `Credentials.Update` takes the credential ID in that position and expects the vault ID in the `VaultID` field of the params. The product therefore needs both IDs at hand when a new token arrives.